# Design note: error handling for automated Claude Tag bundle provisioning

**Context.** An approval workflow creates a bundle for each approved team and attaches it to the team's Slack channel. A bundle packages the credentials, domain entries and instructions that Claude Tag uses. The workflow calls `POST /bundles` and `POST /bundles/{bundle_id}/targets` under `https://api.anthropic.com/v1/organizations/claude_tag`. This API is in beta and requires a Claude Enterprise plan.

**Decision 1: branch on the error code, with a fallback.** The cause of a failure is often given in `error.details.error_code`, but only some errors carry a code, so the handler must accept an empty value.

```bash
code=$(jq -r '.error.details.error_code // empty' response.json)
case "$code" in
  bundle_limit_exceeded)
    echo "Delete a bundle in claude.ai" ;;
  bundle_on_call|bundle_attachment_not_supported)
    echo "Change this bundle in claude.ai" ;;
  "")
    echo "No code: inspect the HTTP status" ;;
  *)
    echo "Unhandled code: $code" ;;
esac
```

**Decision 2: hand the bundle limit to a person.** One bundle per team adds up, and `bundle_limit_exceeded` signals that the organization has reached 400 bundles or more. Because bundles are deleted in claude.ai, the workflow can't clear the condition itself. It stops and asks an admin to remove one.

**Decision 3: route two codes to claude.ai.** For `bundle_on_call` and `bundle_attachment_not_supported`, the remedy is to change the bundle in claude.ai, so the workflow opens a ticket that names the bundle.

**Prerequisite.** Before building, confirm with the Anthropic account team which changes the organization is able to make. Some organizations can't make all of them through the API, including those with customer-managed encryption keys and those whose data is stored outside the US.